One part of the Claude API isn't subject to ramp limits, the caps on rapid growth in token usage. Its constraints are a requests per minute (RPM) limit to all API endpoints and a ceiling on the batch requests that can sit in the processing queue simultaneously. Those limits are shared across all models, so choosing another model doesn't open a new allowance. This is the Message Batches API.